**Setting up an evaluation across Sonnet generations**

An evaluation of Claude Sonnet 4.6 against Claude Sonnet 5 needs a basis for deciding which configurations to compare. The recommended basis is observed thinking length: measure how much each model thinks, then pair runs of similar length. Pairing by the name of the effort level, the Claude API setting for intelligence versus token spend, is less reliable because the scales are offset. Claude Sonnet 4.6 needs `max` to be roughly comparable in intelligence to Claude Sonnet 5 at `high`.